Setting `prefix_mismatch_behavior` to `"drop_block"` offers an alternative to removing thinking blocks by hand after the Claude API 400 `Invalid signature in thinking block`, which edited history triggers.

```json
{"prefix_mismatch_behavior": "drop_block"}
```

It works only with thinking on, so it is unavailable with Claude Sonnet 5.5's `between_tools` mode. The error occurs on Claude Opus 5.6, Sonnet 5.6, Fable 5.2 and Mythos 5.2 for every account, and under preserved thinking on Claude Opus 5.5, Sonnet 5.5, Haiku 5.5, Fable 5.1 and Mythos 5.1.